A freshly installed copy of the Commercial Counsel Plugin (commercial-legal) has no record yet of the team that will use it. Before any other skill runs, the team is meant to be interviewed about its commercial contracts practice so that a team practice profile can be written. That job falls to cold-start-interview, a skill in Anthropic's anthropics/claude-for-legal repository on GitHub, whose description names it as the sole skill to run on a new install.